Changing a setting in a desktop application means finding the right button, clicking it and perhaps typing a value. To do such work, Claude must see what is displayed and send input back. The Claude API covers both halves in one Anthropic-provided tool: Claude takes screenshots and issues mouse and keyboard commands against GUIs, web apps and other visual interfaces. That tool is computer use.